Staring at GitHub's token screen, a developer at a board-game rules app has to decide which permissions to tick. The agent will clone a private codebase, read its bug reports and propose fixes as pull requests.

For GitHub tokens used with Claude Managed Agents (beta, header `managed-agents-2026-04-01`), the required scopes depend on the action:

| Action | Required scopes |
| --- | --- |
| Clone a private repository | `repo` |
| Create pull requests | `repo` |
| Read issues | `repo` (private) or `public_repo` |
| Create issues | `repo` (private) or `public_repo` |

All three of this agent's jobs call for `repo`, since the repository is private and pull requests are involved. An agent that only read or created issues on a public repository would need just `public_repo`. Either way, the token should be a fine-grained personal access token with the minimum required permissions.